Which Claude models may this organization actually use? The question tends to come up after a deployment starts returning 404 `not_found_error` responses that name a model, because such a response can mean a typo, a retired ID or a model unavailable to the organization. The Claude API answers it with one call, which returns the set of models open to that organization:

```http
GET /v1/models
```